**How do I retire an environment through the Claude API? Is there a specific call for it?**

Yes. The Claude API has a beta endpoint named Archive Environment, and it archives one environment identified by its ID. Send an HTTP POST to `/v1/environments/{environment_id}/archive`, putting the environment's ID in place of `{environment_id}`. On Anthropic's own API host the request looks like this:

```bash
curl https://api.anthropic.com/v1/environments/$ENVIRONMENT_ID/archive \
    -X POST \
    -H 'Content-Length: 0' \
    -H 'anthropic-version: 2026-10-21' \
    -H 'anthropic-beta: managed-agents-2026-04-01' \
    -H "Authorization: Bearer $ANTHROPIC_API_KEY"
```

A successful call answers with status 200 and the environment resource, a `BetaEnvironment` object. Before running it, keep in mind that an archived environment can no longer be used to create new sessions.